# Skill versions in the Claude API: the collection path

The Claude API treats the versions of a skill as a resource nested under that skill. Four endpoints operate on skill versions, and they are divided between two URL paths. The shorter path, `/v1/skills/{skill_id}/versions`, carries the create and list operations. The longer path, `/v1/skills/{skill_id}/versions/{version}`, carries the get and delete operations. Names in braces are path parameters, meaning values that the caller places directly in the URL.

The shorter path can be called the collection path, because it refers to a skill's versions as a group and does not single out any one of them. Its only path parameter is `skill_id`, which identifies the skill. Two HTTP methods apply to it, and the method decides which operation runs.

**Create Skill Version** uses POST. It creates a new version of the skill named by `skill_id`:

```
POST /v1/skills/{skill_id}/versions
```

**List Skill Versions** uses GET. It lists the versions of the skill named by `skill_id`:

```
GET /v1/skills/{skill_id}/versions
```

These two request lines have identical URLs, so a reader checking code has to look at the method to tell them apart. POST adds a version to the skill, and GET reports the versions that the skill has. Neither line includes a `version` path parameter. That second parameter appears only on the longer path, where GET retrieves one version and DELETE removes one.